On macOS, the agent helper of Claude Desktop on third-party (3P), the binary that runs chats, tasks, and Code sessions, is Developer ID signed and notarized. Its signing identity has two parts:

- Team ID: `Q6L2SF6YDW` (Anthropic PBC)
- Signing ID: `com.anthropic.claude-code`

Organizations that use the binary-authorization tool Santa can add a `TEAMID` allow rule for `Q6L2SF6YDW`, and that rule covers the helper across version updates.